**Workload identity provider in Claude Tag**

**Workload identity provider** is a field on a Google Cloud identity in Claude Tag's federated agent access, the feature through which Claude acts in Slack channels under the organization's agent identity. It takes the full resource name of a provider in a workload identity pool, under a numeric project:

```
//iam.googleapis.com/projects/<number>/locations/global/workloadIdentityPools/<pool>/providers/<provider>
```

Workforce identity pools aren't supported in this field.